**Q: Beyond models and dashboards, what does the Rill plugin offer for configuration and styling?**

Three of the eight skills in the Rill plugin, listed in the Claude marketplace, cover that ground. Connector configuration falls under `rill-connector`. Settings that apply at the level of the whole project fall under `rill-rillyaml`. Theming is handled by `rill-theme`. Connectors and themes both appear among the resource types of the Rill business intelligence platform that the plugin teaches an agent about, alongside models, metrics views, canvas dashboards and explore dashboards. These three skills, like the other five, load automatically during work on Rill project files and can be invoked directly.